Who signs out whom when a device is lost and a Claude Enterprise organization has no API key? For another member, an owner opens the Members page of claude.ai organization settings and uses **Sign out everywhere**, which stands in for the lookup and the API request. For their own sessions, the owner goes to claude.ai account settings, since the action can't target their own account. Being ready to use the Admin API's beta sign-out endpoint instead means creating a key ahead of time with two scopes, `read:members` and `write:members`.